To find out whether an invited person has joined a Claude Enterprise organization, read the invite through the Admin API. Someone who took up the emailed invitation shows as `accepted` and is now a member. If the server-assigned deadline went by first, the invite reads `expired`; that deadline is the `expires_at` field. Until either happens it reads `pending`. People can also become members through single sign-on, in organizations that have it set up.